**No content normalization, so local hashes match**

The server behind Claude API memory stores (beta) performs no content normalization on a memory's text. A client that knows the text can therefore encode it as UTF-8, run SHA-256 over those bytes, and arrive at the hash the server holds. This offers an alternative to the usual route of copying the hash from a prior read or list call. The value is the memory's `content_sha256`, which an Update a Memory request accepts in its `precondition` as the expected hash of the stored memory.